`fallbacks` and the top-level `cache_control` field are two request settings that Claude Platform offers but Amazon Bedrock's `bedrock-runtime` endpoint (the `InvokeModel` and `Converse` APIs) does not support. The `fallbacks` parameter requests server-side fallback, and the top-level `cache_control` field turns on automatic prompt caching. The endpoint lacks several other Claude Platform capabilities too, but these two come with a stated replacement. Use the client-side fallback pattern where you would have sent `fallbacks`, and use explicit cache breakpoints where you would have set `cache_control` at the top level.